A warning from Claude Code plugin validation that nothing in a `skills`, `agents`, or `commands` directory was read means that the directory, under the plugin or `.claude` root, is a symlink. A per-directory warning that counts skipped entries points to symlinks among that directory's entries, and the count covers those a session would load. Both warnings exist because `claude plugin validate` leaves symlinks within the named directory unfollowed.